Spanish is the highest and Yoruba the lowest non-English entry for two Claude models in Anthropic's multilingual results. In Spanish, Claude Fable 5.2 reaches 99.8% of its own English score and Claude Opus 5.6 reaches 99.6% of its own. In Yoruba the figures are 98.5% for Claude Fable 5.2 and 97.2% for Claude Opus 5.6. The other reported languages fall between those ends. These are Global-MMLU scores, meant for comparing languages within a model rather than ranking models.